A developer preparing a conference workshop wants a long, realistic written brief for a web application, detailed enough to cover both behavior and visual design. One example sits in Anthropic's GitHub repository anthropics/riv2025-long-horizon-coding-agent-demo, in the file `prompts/canopy/BUILD_PLAN.md`. It is a project specification for Canopy, a JIRA-like project management application with issues, sprints, Kanban boards, epics and dashboards. The file spells out core functionality, such as sprint, board and backlog management, and separate aesthetic guidelines covering colors, typography, spacing, borders and buttons.

The developer should know the repository's status before borrowing from it. It was built for the AWS re:Invent 2025 demo and is archived and no longer maintained. The code is provided as-is for reference, and its README asks anyone adapting it to treat it as a starting point rather than a production-ready template.